Pages of 500 results are how unidentified addresses are fetched from TRES Finance for the contacts export. The first request uses `limit: 500` and `offset: 0`, and each later request adds 500 to `offset` until the number of entries gathered reaches `totalCount`. The other variables are `identificationState: "UNIDENTIFIED"`, `excludeInternalAccounts: true` and `fiatCurrency: "usd"`. All of them go to the `accountTxsSummary` GraphQL query, as specified by the TRES Finance plugin's `tres-export-3rd-party-contacts` skill for Claude Code.